Keeping only selected block types when resending an assistant turn can break tool use on the Claude API. Such a filter has to let through `thinking` as well as `redacted_thinking`, and each of those blocks must return untouched, even when its `thinking` field is empty. Otherwise the request can get a 400 `invalid_request_error` that begins with a position like `messages.1.content.0` and contains:

```text
`thinking` or `redacted_thinking` blocks in the latest assistant message cannot be modified. These blocks must remain as they were in the original response.
```